**I put `example.com` on the MCP allowlist of our self-hosted Claude Managed Agents server, figuring it would cover `mcp.example.com` too. Shouldn't it?**

It doesn't. Allowlist entries in self-hosted Claude Managed Agents are exact hostnames, and a hostname does not cover its subdomains. List the precise hostname of the Model Context Protocol (MCP) server under `mcp.allowed_hostnames` in the YAML settings file:

```yaml
mcp:
  allowed_hostnames:
    - mcp.example.com
```

When the file already contains an `mcp` section, edit that section. Apply the change afterward, and do so before saving an agent that uses the server, since the host has to be allowed at save time.